On-call engineer Sunniva wants her pager to go off if Anthropic suspends her company's whole organization, while an emailed warning should only open a ticket. Her alert rule currently treats every action by Anthropic alike.

The distinction is available from List Review Notices (`GET /v1/compliance/review/notices`) in the Claude API's beta Compliance API. A notice whose `kind.type` is `action_taken` also carries an `action` object inside `kind`, and its `type` is one of three values:

- `warning_letter`: Anthropic emailed the organization a warning.
- `organization_banned`: Anthropic suspended the whole organization.
- `other`: only the notice's `message` names the action.

```json
{
  "kind": {
    "type": "action_taken",
    "action": {
      "type": "organization_banned"
    }
  }
}
```

She pages on `organization_banned` and opens a ticket on `warning_letter`. For `other`, her rule forwards the `message` text to a person, because no other field names the action.